An inventor who writes that competitors do something similar has raised a novelty problem in the disclosure itself. So has one who pitches the idea as an existing product "but for" something else (Uber-for-dog-walking framing), one who moved a known technique such as gradient boosting into a new domain such as customer churn prediction, and one who lightly tuned a feature of an existing public product. These four patterns are the novelty red flags in the invention-intake skill, from the ip-legal plugin in Anthropic's claude-for-legal repository.